**New to AWS, with a folder of PDF manuals.** I want Claude to read them through Amazon Bedrock. I see two ways to call a model on the `bedrock-runtime` endpoint, Converse and InvokeModel, and I can't tell which one accepts PDFs.

**Reply:** Either one does. PDF support for Claude on `bedrock-runtime` is available through the Converse API and also through the InvokeModel API, so PDFs alone don't decide the choice for you. Two Bedrock limits affect how you send the manuals. URL sources for documents and the Files API aren't supported on this endpoint, and Bedrock caps a request payload at 20 MB, which a large document might reach before the token limit does.